**Finding out that a server's default answer is deny**

An AI security server left with a rule that rejects everything would block every checked request once Claude Enterprise Inference hooks are enforcing. The problem can be spotted first: one synthetic prompt goes to the address and headers presently in the endpoint form, and the verdict given to it, allow or deny, is displayed. That control is **Test connection**. Don't read more into a pass than it shows, since file-frame inspection and large request bodies go untested; no file frame is sent.